**Worked example: a large multi-agent session in Claude Code 2.1.326**

A developer uses Claude Code, Anthropic's agentic coding tool, with agent teams enabled, and she turned on Code Mode some time ago. She updates to version 2.1.326 and starts a session.

The session starts in Code Mode. This release added support for turning on Code Mode while agent teams are enabled, and because she had already turned it on, her sessions with teams on now begin that way. Permission checks in Code Mode changed too, so more sandboxed commands ask her first or are refused. She presses Ctrl+O to read the hidden startup notices. She works on Windows, where the session's first Bash command now runs about a second faster.

Later, 25 subagents are running. That is above the threshold of 20, so token counts for background agents whose transcript she hasn't opened refresh every 5 seconds, which reduces CPU use. She opens one subagent's view and sees `esc to stop` in the footer, a hint shown where Esc would stop that subagent. When a request fails, the empty prompt tells her what to do.

While the session waits on a background command, its Program Status Protocol (OSC 7501) report shows it as working instead of done. Those reports now list background commands, monitors and MCP tasks.

On another day she follows a `claude remote-control` session from her phone. Replies stream in as they are written, as they also do for Claude Desktop and VS Code sessions. The release also improved how secrets are masked in push notifications from Remote Control and cloud sessions.